**Worked example: handing the Monday report to Claude**

One job that registrants for Anthropic's Claude SMB Tour workshops wanted done was pulling numbers from three systems into the Monday report. This example follows a hypothetical owner through that task, using points from a September 10, 2026 article by Lina Ochman, Anthropic's Head of U.S. SMB.

**Choosing the task.** The owner's choice is typical. About two-thirds of registrants' requests were about running the business, a third were about growing it, and reporting led all use cases outside of marketing.

**Connecting QuickBooks.** Ochman states that existing permissions carry over, so whatever an employee can't see in QuickBooks stays out of that employee's view through Claude. The owner also controls whether conversations are used to improve Claude, and Anthropic doesn't train on them by default on Team and Enterprise plans.

**Checking early reports.** Ochman's second lesson from the tour was that owners give AI important work but worry about accuracy. The approach that resonated most was to treat Claude like a new employee at first. The owner therefore validates the first reports and borrows a habit from Rick Smith of Broadcast Blinds, who prompts Claude to flag when it is assuming versus knowing.

**Delegating more.** As trust builds and Claude gains context on daily workflows, the owner can hand over more.

A real firm in Ochman's account took on far larger operational work. A five-person trucking compliance shop in Tennessee lost 60% of its clients in a downturn and then received 30 days' notice from its core software vendor. The team rebuilt the system with Claude, brought its fuel tax filing error rate from 7% to zero, and became able to handle double its old peak volume with the same five people.